`zoom-apps-sdk` is the skill that `zoom-general`, the cross-product reference skill of the partner-built Zoom plugin in Anthropic's knowledge-work-plugins repository, assigns to several in-meeting scenarios. In-Meeting Apps, which run inside Zoom meetings, need it together with `zoom-oauth`. Immersive Experiences, meaning custom video layouts with the Layers API, list it alone. So do Collaborative Apps, which provide real-time shared state in meetings.